**Reading a single built-in auto mode rule**

*`claude auto-mode defaults` dumps a wall of JSON. Do I need a `jq` filter to read just the git rule?*

No `jq` is needed. Claude Code's `claude auto-mode defaults`, which prints the built-in rules for the auto mode classifier, accepts a `--label` flag. Give it the start of the rule's label to read that rule's full wording:

```bash
claude auto-mode defaults --label 'Git Destructive'
```

The match is a case-insensitive prefix on each rule's label, so capitalization doesn't matter, but your text has to be how the label begins. Of the four sections (`environment`, `allow`, `soft_deny`, and `hard_deny`), any that has no matching rule prints as an empty list.